An engineer inherits a farm-advisory chatbot that calls Claude through Claude Models on Google Cloud (Google managed). Its retry module, which resends refused questions to another model, sets the beta header `fallback-credit-2026-06-01`. A newer date appears in examples she has seen, and she wonders whether the discount on those retries is switched on at all.

That header belongs to fallback credit, the beta Messages API feature that avoids paying to cache a conversation twice after a refusal. The earlier-dated `fallback-credit-2026-06-01` is listed as an alternative to `fallback-credit-2026-07-01` on every supported platform, hers included.

To confirm the saving, she reads `usage.fallback_credit` on a retry that sent the refusal's `fallback_credit_token`:

```json
"fallback_credit": { "status": { "type": "redeemed" } }
```

A `redeemed` status means the credited tokens moved from `cache_creation_input_tokens` to `cache_read_input_tokens`.